**`save-agent-proxy-key`**

`/usr/local/sbin/save-agent-proxy-key` (owned by root, mode 755) stores the key for Claude Code's self-hosted Agent Proxy (public beta). It reads the key silently with `read -rs`, writes the key file and prints `Saved`.

```bash
#!/bin/bash
set -eu
KEY_FILE=/etc/agent-proxy/agent-proxy-key
[ -t 0 ] || { echo 'Run this in a terminal' >&2; exit 1; }
[ -f "$KEY_FILE" ] && [ -w "$KEY_FILE" ] || { echo "Can't write $KEY_FILE" >&2; exit 1; }
read -rs -p 'Agent proxy key: ' KEY
echo
[ -n "$KEY" ] || { echo 'No key entered' >&2; exit 1; }
printf '%s' "$KEY" > "$KEY_FILE"
echo Saved
```

Start it with `sudo -u agent-proxy bash /usr/local/sbin/save-agent-proxy-key`, and issue the key only after `Agent proxy key:` appears. If `sudo -l` lists `log_input`, `log_ttyin` or `LOG_INPUT`, `sudo` can record the key, so sign in as root without `sudo` and substitute `runuser --pty -u agent-proxy --`.